**Q: Experienced Swift dev here. I need one list of all searches, fetches and code runs in a conversation, including ones whose result didn't come back in the same response. Does Claude for Foundation Models have that?**

It does. In Claude for Foundation Models (a beta package for the OS 27 betas), read this property on the session's transcript:

```swift
session.transcript.claudeServerToolActivities
```

It lists every server-side tool round-trip in the conversation. Server-side tools are the web search, web fetch, and code execution tools that run on Anthropic's infrastructure. The property also pairs a call with a result that only arrived in a later response. That case comes up when the model called one of your own client-side tools alongside the search.